# Trace: two test runs in flight at once

Async tools on the Claude Messages API let an application answer a slow call at once with `"status": "running"` and deliver the outcome later in another `tool_result`. This trace follows Anthropic's Python loop when `claude-opus-5-6` calls `run_tests` for two packages, `api` and `web`. The ids `A`, `B` and `W` stand in for real `tool_use` ids.

**Both calls start.** The loop tracks them in dicts keyed by `tool_use` id. `running` maps `A` and `B` to futures, because neither final result is in `messages`. `packages` maps them to `"api"` and `"web"`, ready for a failure or a stop. `last_results` holds the two running results until a response from Claude follows them.

**Claude calls `wait` (id `W`), and `web` crashes during the hold.** A slow tool signals failure by raising in its background work. The loop finds the error with `future.exception()` and sends:

```json
[
  {"type": "tool_result", "tool_use_id": "W", "content": "A result arrived."},
  {"type": "tool_result", "tool_use_id": "B", "content": "web: RuntimeError: runner crashed", "status": "failed"}
]
```

The `wait` answer is only a status line. The outcome travels under `B`, after the results for the current response's calls. The other two possible answers are "No news. The wait ended after N seconds." and "No call is running."

**`api` finishes cleanly.** With no exception, `future.result()` becomes `content`, and the block has no `status` field. The tool built that string like this:

```python
return f"Output of the tests of {package}:\n" + output.replace("<", "&lt;").replace(">", "&gt;")
```

Real output is untrusted text, so it is labeled with its origin and its angle brackets are escaped. An error message that quotes the output needs the same treatment. With two runs in the conversation, naming the package can also help Claude tell the calls apart.